Browser sign-in for Claude for Microsoft 365 in Claude for Government, where the add-in is in early access, has four steps. The user:

1. Enters their agency email address.
2. Signs in through the agency's identity provider.
3. Acknowledges the U.S. Government system-use notification.
4. Checks that the code in the browser matches the short code in the Claude pane in Office, then selects **Approve**.